**Q: My Claude Managed Agents deployment is scheduled for 9:00, but the session started a few minutes later. Is something wrong with my cron expression?**

Probably not. Claude Managed Agents jitters the actual firing of a scheduled deployment to spread load. The jitter is up to 15% of the interval between runs, with a minimum of 5 seconds and a maximum of 9 minutes.

The size therefore depends on how often the deployment runs. For a schedule that fires every 10 minutes, 15% of the interval is 90 seconds. For a daily schedule, 15% of a day would be far larger, so the 9-minute maximum applies. To check the expression itself, look at `schedule.upcoming_runs_at`, which lists the next fire times.